**When a Claude Code self-hosted runner drains, the workspace gets deleted. I assumed it pushed the commits first. Doesn't it?**

Only if you turn on `--push-outcome-on-release` (env var `SELF_HOSTED_RUNNER_PUSH_OUTCOME_ON_RELEASE`), which is off by default. With it on, a session end that the runner initiates, such as a drain or an idle release, pushes primary session branches with new commits to `origin` before the workspace is deleted.

The push is best-effort and adds 30 seconds to the shutdown budget. Resuming from those branches requires git 2.29 or later. Restrict push access to `claude/*` refs. Repositories that a `checkout` lifecycle hook prepared aren't pushed, so snapshot those from your `post-session` hook. The runner belongs to self-hosted environments, in public beta on Team and Enterprise plans.